**Snyk Security: An Overview of the Plugin**

Snyk Security is a plugin listed in the Claude marketplace. Its listing states its purpose in one sentence: "Easily find and fix security issues in your applications leveraging Snyk platform capabilities." The plugin therefore draws on the Snyk platform for its security work, and it is concerned with both finding problems and fixing them.

The listing describes this work in terms of Snyk MCP, which it says enables AI assistants to perform comprehensive security scanning on four kinds of target: code, dependencies, infrastructure and containers. The stated aim is to integrate Snyk's security capabilities directly into an AI-assisted development workflow, so that vulnerabilities are identified and fixed proactively during code generation and review.

Five scanning types are supported:

1. SAST, short for Static Application Security Testing
2. SCA, short for Software Composition Analysis
3. IaC, short for Infrastructure as Code
4. Container Security
5. SBOM/AIBOM, which refers to Software and AI Bills of Materials

The fifth entry covers two documents under one heading. An SBOM is a Software Bill of Materials, and an AIBOM is an AI Bill of Materials. The listing describes this capability with two verbs, generate and test, which means that the plugin both produces bills of materials and checks them.